Peter Zaffino, CEO of AIG, said the company's partnership with Anthropic "will fundamentally transform how we approach underwriting at scale." In his description, the collaboration is about propelling growth and giving AIG's underwriters tools to make better decisions at an accelerated pace. He tied that to AIG's ability to serve more clients with greater insight. His statement is quoted in Anthropic's guide "Claude for the financial industry."